**Briefing: what the ACME retail README counts as a good answer**

The README for the retail example in Anthropic's anthropics/commerce-agents repository pairs six single prompts with a description of a good answer. Each prompt is run in a fresh session against the made-up ACME store, four on the shopper storefront and two on the merchant portal.

**Storefront prompts**

- *Reordering a resistance band set.* A good answer locates the set in order history, adds one to the cart, and points out that today's price differs from the price paid earlier.
- *Returning an unused yoga mat.* The answer should read the order and the returns policy, count 30 days from the delivery date, report that the window has closed, and not open a return.
- *A universal travel adapter that can charge a laptop.* The README expects one search and one product card, the 65 W adapter, with no clarifying question.
- *Car-camping gear for two couples under $600.* The plan should be sized to four (one family tent, four sleeping bags, one stove, one cooler) and totaled. The answer says the sum is over $600 and names what to drop or share.

**Portal prompts**

- *Which category drove last week's change in sales?* A good answer reads the snapshot and the daily series. Kids-room, the only category the data breaks out, gained more than the whole store, so the rest slipped. The answer also states that the data has no full category split.
- *Filling in wall coverage and material on the ocean wall decals listing.* Neither value is in the record, so the answer asks the merchant for them instead of writing a material or coverage figure into the page.